**`BetaGoogleManagedProjectRetiredKey`**

`BetaGoogleManagedProjectRetiredKey` is an object in the Claude API's beta Data Controls API for Google-managed projects, the API that handles encryption keys and storage buckets for Claude on Google Cloud's Agent Platform. The object stands for an encryption key that a region has retired. The customer is to keep that key usable until its `expires_at`.